**When to leave the approach up to the agent**

**Q:** I'm building a code review skill in the Agent Skills format. Do I need to script every move the agent makes while it reviews?

**A:** No. Give the agent freedom when multiple approaches are valid and the task tolerates variation. A code review skill can describe what to look for without prescribing exact steps:

```markdown
## Code review process

1. Check all database queries for SQL injection (use parameterized queries)
2. Verify authentication checks on every endpoint
3. Look for race conditions in concurrent code paths
4. Confirm error messages don't leak internal details
```

The list names the concerns and leaves the method to the agent. Save exact, fixed instructions for operations that are fragile, need consistency, or must follow a specific sequence.